`client.Files.List` and `client.Files.Delete` list files and delete a file in the Anthropic Go SDK. `List` takes an `anthropic.FileListParams` value, sends GET /v1/files, and returns `(*pagination.PageCursor[anthropic.FileMetadata], error)`. `Delete` takes the file ID string and an `anthropic.FileDeleteParams` value, sends DELETE /v1/files/{file_id}, and returns `(*anthropic.DeletedFile, error)`.

```go
// Signatures
client.Files.List(ctx context.Context, params anthropic.FileListParams) (*pagination.PageCursor[anthropic.FileMetadata], error)
client.Files.Delete(ctx context.Context, fileID string, body anthropic.FileDeleteParams) (*anthropic.DeletedFile, error)
```